An app that prints only text blocks can show nothing while Claude Opus 5.6 works through tool calls. The cause is the default behavior: Claude's notes between calls, known as progress updates, arrive in thinking blocks that are empty unless requested. One display value populates those notes and keeps reasoning hidden by leaving the reasoning blocks blank. On the Messages API that value is `"updates"` for `thinking.display`, a beta setting that needs `thinking-display-updates-2026-08-18`. The app must then also render thinking blocks that have text.